A real-estate listings tool, written in Ruby, sends hundreds of property write-ups to Claude in one bulk job. Its import code treats every returned item as a finished reply, and the developer wants to separate the good ones from those that failed or never completed.

In the Claude API Ruby SDK, each Message Batch entry yielded by `results_streaming` has a `result` whose `type` is one of four Symbols: `:succeeded`, `:errored`, `:canceled` or `:expired`. A `case` statement routes them:

```ruby
client.messages.batches.results_streaming(batch.id).each do |entry|
  result = entry.result
  case result.type
  when :succeeded
    puts "[#{entry.custom_id}] #{result.message.stop_reason}"
  when :errored
    puts "[#{entry.custom_id}] #{result.error.error.type}"
  else # :canceled or :expired
    puts "[#{entry.custom_id}] #{result.type}"
  end
end
```

The reply is read from `result.message` in the `:succeeded` branch. The `custom_id`, the label given to each request, shows which listing each outcome belongs to.